**`GET /v1/organizations/analytics/users`**

List User Activity belongs to the Claude platform's beta organization Analytics API. It returns per-user activity for a given day and uses cursor-based pagination. The related type `BetaAnalyticsUserGroupBy` names the dimension by which user activity can be grouped, and it has exactly one value, `"rbac_group_id"`.

```
GET /v1/organizations/analytics/users

BetaAnalyticsUserGroupBy = "rbac_group_id"
```